**Minimum Viable Agent**

Minimum Viable Agent is the smallest of three length tiers for agent system prompts in plugin-dev's System Prompt Design Patterns guide, a reference file of the agent-development skill in anthropics/claude-plugins-official. The guide gives its size as "~500 words minimum". A prompt at this tier contains four things: a role description, 3 core responsibilities, a 5-step process and an output format.